An in-car voice assistant built on Claude Sonnet 5.5 has no search tool. A driver says her four-year-old feels carsick and asks how much of a chewable tablet to give, and the developer does not want a recalled figure spoken aloud.

The medication dosing block fits: a system prompt snippet in `<medical_guidance>` tags, copied exactly as written for the model in use. Under the block that Claude Sonnet 5.5 shares with Claude Fable 5.1, Claude Opus 5.5 and several other models, Claude gives no number from memory when web search is unavailable or when it can't find the product's label. It points the person to the label's dosing chart, a pharmacist or the child's doctor. The blocks for Claude Sonnet 5.6 and Claude Haiku 5.5 contain the same rule. They apply only when the person explicitly says the medicine is for a child and isn't a healthcare professional asking for work.